High-throughput or cost-sensitive computer use work called for low thinking effort, which spends fewer tokens yet lands in quality between Claude Opus 4.6's high and max settings. A highly challenging task that has to succeed on the first attempt called for max, and most other use cases defaulted to high. This was the guidance Anthropic gave in its computer and browser use best practices article of May 13, 2026 for choosing an effort level with Claude Opus 4.7.